A publishing group is moving its editors' laptops from one organization to another in its third-party deployment of Claude Desktop. Gareth, the administrator, has drafted a checklist that tells each editor to rebuild projects, recurring jobs and saved skills by hand.

Much of that checklist is covered by `claudeAiImport.automatic3pImport`, the configuration key that brings content over to a computer's new organization. Claude Desktop v2.31226.0 (2026-10-08) extended what it brought for third-party deployments, adding:

- Cowork artifacts, projects, memory and global instructions
- scheduled tasks from Cowork and Code
- uploaded plugins
- saved skills
- the optional plugins a user had on

In that release, the last item had a condition. It covered optional plugins from the organization's plugins directory, or from a marketplace served from the organization's gateway's or bootstrap server's own address. Gareth can drop the manual steps for these items on computers running that version.